An organization whose inference gateway authenticates with an API key needs a place to put that key in Claude Desktop on 3P. The Admin Console does not offer the setting, so it has to be supplied by another route, such as an MDM profile or the local configuration file. The string belongs in `inferenceGatewayApiKey` (Gateway API key), which dates from version 1.2581.0.